**Interview question: "A client's software has only a user interface. How could Claude operate it?"**

*What the interviewer is testing.* Whether the candidate knows the browser and computer toolsets in Anthropic's SDKs, along with their conditions.

*A strong answer.* "With no programmatic interface to call, I'd let the agent use the application through a web browser or on a desktop. Anthropic offers a browser toolset class and a computer toolset class for that. They're beta features in the Python and TypeScript SDKs. From SDK code they run the browser use tool or the computer use tool, and my side supplies the browser or desktop through a driver, the component that operates it."

*Follow-up: "How does the outcome of an action get back to Claude?"*
"The driver returns something for each call that it receives, and the SDK builds the `tool_result` from that return value."

*Follow-up: "The client has standardized on `claude-haiku-5-5`. Is that a problem?"*
"No, it's supported, and it's the one Haiku model on the list of fourteen. The other thirteen are four Opus models (`claude-opus-4-8`, `claude-opus-5`, `claude-opus-5-5`, `claude-opus-5-6`), three Sonnet models (`claude-sonnet-5`, `claude-sonnet-5-5`, `claude-sonnet-5-6`), three Fable models (`claude-fable-5`, `claude-fable-5-1`, `claude-fable-5-2`) and three Mythos models (`claude-mythos-5`, `claude-mythos-5-1`, `claude-mythos-5-2`)."

*Follow-up: "Their backend is written in Go."*
"The toolset classes are offered in Python and TypeScript, so the agent that uses them would be written in one of those two languages."

*Weak answers.* Candidates lose credit for leaving out the beta status, for assuming that the SDK supplies the browser or desktop, or for saying that the driver assembles the `tool_result`.